# Decision guide: choosing a plugin source for a plugin kept in git

Each entry in a Claude Code `marketplace.json` has a `source` that says where Claude Code fetches that plugin. For a plugin kept in git, its location decides the type.

**Is it a subdirectory of the marketplace repository itself?** Write a relative path such as `"source": "./plugins/formatter"`. It resolves from the marketplace root, the directory containing `.claude-plugin/`, and so means `<root>/plugins/formatter`. This choice works only when Claude Code has the marketplace's files, which a marketplace added as a direct link to `marketplace.json` doesn't provide.

**Is it a whole repository on GitHub?** Choose `github` and give `repo` in `owner/repo` form. You may add `ref` and `sha`, or omit both.

```json
{ "source": "github", "repo": "your-org/formatter", "ref": "v2.0.0" }
```

**Is it a whole repository on another git host?** Choose `url`. It needs a full git URL beginning with `https://`, `http://`, `file://`, or `git@`, and `owner/repo` shorthand isn't accepted. The `.git` suffix can be left off, which lets Azure DevOps and AWS CodeCommit URLs go in unchanged.

```json
{
  "source": "url",
  "url": "https://gitlab.example.com/your-group/formatter.git",
  "ref": "main"
}
```

**Is it one folder in some other repository?** Choose `git-subdir`, put the folder in `path`, and Claude Code installs only that subdirectory. Unlike the `url` type, its `url` field takes GitHub `owner/repo` shorthand as well as a full git URL.

```json
{
  "source": "git-subdir",
  "url": "https://github.com/your-org/monorepo.git",
  "path": "tools/formatter"
}
```

For a large monorepo, `git-subdir` can install the plugin while skipping most of the repository's other files. That saving has two conditions: the URL is `https` or SSH, and the host supports partial clones.